"Include sensitive topics in memory" is a Claude memory setting that lets Claude remember personal or sensitive subjects, such as health, that it otherwise does not store. It is off by default and can be turned off again at any time. With it on, Claude remembers things like a gluten allergy when suggesting recipes for weekly meal prep. Anthropic's stated reasoning, from August 25, 2026, is that what some consider sensitive, others may consider useful for Claude to remember.